**Q: With a named AWS profile, I assume my developers must run `aws sso login` themselves before opening Claude Desktop each morning?**

They don't have to, because the app runs it for them. With named profile authentication (`inferenceBedrockProfile`) in Claude Desktop on 3P with Amazon Bedrock, first launch shows a welcome screen if the AWS SSO cache is fresh. Otherwise the app prompts in-app and runs `aws sso login` for the user, which opens the browser. When the IAM Identity Center session expires, the app prompts in-app and re-runs the command.

Each device needs AWS CLI v2 and a pushed `~/.aws/config`. If `inferenceBedrockAwsCliPath` is unset and the app can't find the AWS CLI, it can't run the login.